Eight ad platforms and three Google measurement products can be read from a single Claude marketplace plugin. The three Google products are Google Tag Manager, Google Search Console and Google Analytics (GA4). The eight ad platforms are Walmart Connect, ChatGPT Ads, Amazon Ads, LinkedIn Ads, TikTok Ads, Meta Ads (covering Facebook and Instagram), Microsoft Advertising (also called Bing Ads) and Google Ads. The plugin that reads all of them, without modifying anything, is Adspirer Marketing Analytics & Attribution.